**Briefing: What Step 2 of the Estate & Tax Brief Collects**

Step 2 of the `estate-and-tax-brief` skill, part of Anthropic's Claude for Financial Advisors plugin, establishes what a household's estate plan intends. Claude pulls the plan from the estate platform, for example Wealth.com, and must take its intent from what the platform reports, never from what a plan of that kind usually says. Four items are collected.

**Plan structure.** This covers each trust by name and type, such as a revocable living trust or an ILIT (irrevocable life insurance trust), what each trust is supposed to hold, and who the plan says inherits what.

**Key documents.** For the will, trust agreements, powers of attorney and healthcare directives, the brief states whether each one is actually signed and executed, not merely on file. The status comes from the platform's document inventory. Neither a document's type nor its presence in the file is grounds for inferring that it was executed.

**Document-internal problems.** Wealth.com records estate insights per document, covering problems that keep a document from doing its job: not executed, unsigned, missing pages. Claude is told to present them as observations to discuss rather than as findings or a legal review, and to note that they can change as documents are re-examined.

**The balance sheet.** This lists each major asset or account, how it is owned and who it pays on death, as the estate platform has it on file. The skill treats it as the record as it stands, not as the plan's intent. It can therefore stand in for the custodian in Step 4, which gathers what the accounts actually show, while intent comes from the plan structure.